**Where does my custom tool's code actually execute?**

*I gave a Claude Managed Agents agent a custom tool called `lookup_order`. Do I have to upload the Python function somewhere so the session can run it?*

The function stays with you, because your client executes custom tools. When the agent wants `lookup_order`, the session emits an `agent.custom_tool_use` event. Your code checks the event's `evaluated_permission`, which says whether the call is permitted. If it is, you run your own function with `event.name` and `event.input` and return the output in a `user.custom_tool_result` event. With the Python SDK, a call evaluated as `"allow"` looks like this:

```python
if event.type == "agent.custom_tool_use" and event.evaluated_permission == "allow":
    client.beta.sessions.events.send(
        session.id,
        events=[{
            "type": "user.custom_tool_result",
            "custom_tool_use_id": event.id,
            "content": [{"type": "text", "text": call_tool(event.name, event.input)}],
        }],
    )
```

Here `call_tool(name, input)` is a function that you write. A call marked `"ask"` needs approval first, and a denied call is never run.